An intent classifier is an extra component worth considering when a customer support chatbot built with Claude handles incredibly varied tasks. It is separate from the main conversation, and its job is to route the customer's initial query. The design has a cost: it needs an additional call to Claude, and that call can increase latency. Prompt engineering and additional tools are lighter options to consider before adding a layer like this.